A smoke test for a subtitle-timing tool hangs whenever one of its agents asks for permission, since no person is present to click "approve". The developer wants the Python test to say yes to everything that is pending.

Claude Managed Agents (beta, header `managed-agents-2026-04-01`) lists the waiting calls in an idle event's `stop_reason.event_ids`. Inside the event loop of the tool confirmation handler, with `stop` holding that `stop_reason`, this loop allows each call:

```python
for event_id in stop.event_ids:
    client.beta.sessions.events.send(
        session.id,
        events=[
            {
                "type": "user.tool_confirmation",
                "tool_use_id": event_id,
                "result": "allow",
            }
        ],
    )
```

Use it only in a session that has no custom tools and doesn't run in a self-hosted sandbox. It can also return a 400 error when a subagent's idle event arrives ahead of the call's own event. Answering each call whose `evaluated_permission` is `ask` when its event reaches the primary stream avoids that error.